**Questions and Answers About the LILT Plugin for Claude**

**Where is LILT listed, and how is it described?**
LILT is a plugin in the Claude marketplace. Its one-line description reads "High-quality translation with human verification," and its listing page lets a user add it to Claude.

**What does the plugin bring into Claude?**
By LILT's account, it integrates translation capabilities directly into the user's Claude instance. LILT calls those capabilities high-quality and guaranteed.

**What role does a brand play?**
LILT says the plugin carries a brand's unique context into the place where the user is already working.

**How many tools does the plugin include?**
There are five. In the order that the listing gives them, they are `translate_text`, `translate_files_with_verification`, `get_credit_balance_information`, `check_job_status` and `download_job`.

**Which tool names refer to translating?**
Two do. One names text (`translate_text`), and the other names files and verification (`translate_files_with_verification`).

**What do the other three names refer to?**
Both `check_job_status` and `download_job` refer to a job, the first to its status and the second to a download. The name `get_credit_balance_information` refers to information about a credit balance.

**Whose claim is it that the translation is "guaranteed"?**
That word is LILT's, taken from the description on its marketplace listing, as is the statement about bringing in a brand's context.